**We just launched a hosted MCP gateway. OK to announce it in the MCP Contributor Discord?**

That isn't allowed. The Model Context Protocol (MCP) project asks people not to market products or services on its Contributor Discord, and a launch announcement for your gateway is marketing.

Vendors are not unmentionable, but the allowance is narrow: you may mention a vendor only as an example relevant to the MCP specification. If a design discussion turns on how some part of the specification works in practice, citing a vendor's product as an illustration fits the rule. Bringing it up to attract customers does not. The server is there for people working on the protocol and its projects.